**Q: I'm streaming a Claude Managed Agents session on Amazon Bedrock that spawns child threads. How can I tell what state each thread is in without opening a stream per thread?**

Four thread status events cover it. Running means the thread has begun executing. Idle means it has yielded and is awaiting input. Terminated means it will accept no further input. Rescheduled means it hit a transient error and is retrying automatically.

Each of these is emitted on the thread's own stream. For child threads, the event is also cross-posted to the primary stream, so watching `GET /anthropic/v1/sessions/{session_id}/events/stream` shows you status changes of child threads too. The object types are `BetaManagedAgentsSessionThreadStatusRunningEvent`, `BetaManagedAgentsSessionThreadStatusIdleEvent`, `BetaManagedAgentsSessionThreadStatusTerminatedEvent` and `BetaManagedAgentsSessionThreadStatusRescheduledEvent`. Claude Managed Agents is a beta API here, called with the `anthropic-beta: managed-agents-2026-04-01` header.